The editor of a small cooking magazine, Henrik, tests a prompt that writes recipe introductions. His standard is personal: the text should sound like his magazine. He reads every draft, marks a score in a spreadsheet, and finds that the afternoon has disappeared.

Henrik is acting as a human grader, one of three grading approaches for prompt evaluation in Claude Academy's course on Claude with Google Cloud's Vertex AI. Human graders manually review and score outputs. They provide the most flexibility, because a person can evaluate a response against any criteria imaginable, including a house voice. The downside is significant: the process is time-consuming and tedious. The other two approaches are code graders, which check outputs with custom code, and model graders, which have another AI model assess quality.